**Link account**, on the linked accounts page of Anthropic's Verification Portal, starts a new cloud link. After clicking it, you select the cloud and enter an ID. AWS takes the 12-digit account ID, followed by the question **Which kind of AWS account is this?** Google Cloud takes the project ID, not the project number. Microsoft Azure takes two values, the subscription ID and the directory (tenant) ID.